**Briefing: permissions, review and write actions in the Astravue App for Claude**

*Subject.* The Astravue App, listed in the Claude marketplace, can change data in an Astravue workspace as well as read it. This briefing covers what its listing says about access and about changes.

*Whose permissions apply.* The listing states that every request runs with the user's own Astravue permissions. It puts the consequence this way: "Claude sees exactly what you see — nothing more."

*How changes are bounded.* Write actions, meaning requests that alter workspace data, are described by the listing as explicit and as scoped to the work items that the user names.

*Review before acting.* Interactive task and project views open inline, inside the Claude conversation, so that the user can look them over before acting.

*Tools that touch several items.* Four of the listed tool names carry the word "bulk". Three concern tasks: `astravue_bulk_create_tasks`, `astravue_bulk_update_tasks` and `astravue_bulk_delete_tasks`. The fourth, `astravue_bulk_create_tags`, concerns tags.

*Tools that remove things.* Besides the bulk deletion of tasks, the deletion tools include these five:

- `astravue_delete_attachment`
- `astravue_delete_checklist_item`
- `astravue_delete_custom_field`
- `astravue_delete_custom_field_option`
- `astravue_delete_filter`

*Reading these together.* The permission statement covers "every request", so by the listing's account it applies to bulk and deletion requests just as it does to searches.